After a successful `terraform apply`, a developer at a recipe app expects the new meal-planning agent to start working. Nothing runs, and she looks for a resource that she might have missed.

None is missing. The beta Anthropic Terraform provider manages Claude Managed Agents resources such as agents and environments, but it doesn't create sessions. A session is started by the application, or by a deployment on its schedule. Since the recipe app starts its own, the configuration should hand over the IDs that a session needs. For an agent resource named `assistant` and an environment resource named `dev`, the outputs are:

```hcl
output "agent_id" { value = anthropic_beta_agent.assistant.id }
output "environment_id" { value = anthropic_beta_environment.dev.id }
```

The app's backend then uses those two values when starting a session. For scheduled runs, the provider's deployment type is `anthropic_beta_deployment`.